Thinking tokens on the Claude API are output tokens for latency purposes. They belong in the output-token count of a task whether or not the thinking is displayed, so reducing output tokens as a way to shorten a task covers thinking too. They also figure in output speed, abbreviated OTPS and given in tokens per second, which describes how fast a response arrives between its first token and its last.